Bogdan's deployment pipeline skips the refresh step on every run. The first run after a provider upgrade ended with "Provider produced inconsistent result after apply", and he wants to know whether his change was lost.

It was not. The pipeline passed `-refresh=false` on the first `apply` after upgrading the Anthropic Terraform provider from 0.1.0 to 0.2.0 (2026-12-15). State written by 0.1.0 doesn't hold the attributes that are new in 0.2.0, and with that flag the apply can end with the message Bogdan saw. The change still goes through, and the next plan is clean.

He has other environments still on 0.1.0. For those, the way to avoid the message is to leave `-refresh=false` off the first `apply` after the upgrade, so he removes the flag from the pipeline for that run.